Daniel builds the container image for his company's runners and wants every session to have two internal tool servers. He ran `claude mcp add` in the Dockerfile with no extra flags, yet the tools never showed up.

In Claude Code self-hosted environments (public beta on Team and Enterprise plans), MCP servers, which give Claude additional tools, are added for all sessions at image build time with the same `claude mcp add` command used on a desktop install. The flag he missed is `--scope user`, and it is required. The default local scope writes under a per-directory key that the runner doesn't seed into sessions. The corrected Dockerfile lines are:

```dockerfile
RUN claude mcp add --scope user sidecar -- /usr/local/bin/mcp-sidecar
RUN claude mcp add --scope user --transport http internal http://mcp-gateway.svc.cluster.local:8080
```

The first registers a local executable, and the second an HTTP server.